**Tasks and Events Working Group**

The Tasks and Events Working Group, formerly the Triggers & Events Working Group, owns the Events extension of the Model Context Protocol (MCP), according to SEP-3415 (created 2026-10-05). The extension is incubated in the `experimental-ext-triggers-events` repository. Its specification is published in `ext-events`, the official extension repository, under the path `specification/beta/events/`.